When a piece of logic in Voiceflow cannot be handled by an existing integration or by one API request, Claude's Voiceflow plugin has a skill meant for that case. It supports both creating and debugging, across five areas: function code, sandbox behavior, fetch parsing, outputs and exit paths. The claude.com marketplace listing for the plugin names this skill voiceflow-functions.